# Porting Claude Platform on AWS client code between SDK languages: questions and answers

**What is the client called after a move from Python's `AnthropicAWS`?** TypeScript has `AnthropicAws`, C# `AnthropicAwsClient`, Go `anthropicaws.NewClient()`, Java `AwsBackend`, PHP `Anthropic\Aws\Client`, Ruby `Anthropic::AWSClient` and Rust `aws::Client`. The client is in beta. In each language it performs SigV4 (AWS request signing), builds the base URL from the region and handles the `anthropic-workspace-id` header.

**How do the credential options translate?**

| SDK | API key | Access key | Secret key | Profile |
| --- | --- | --- | --- | --- |
| Python | `api_key` | `aws_access_key` | `aws_secret_key` | `aws_profile` |
| TypeScript, PHP | `apiKey` | `awsAccessKey` | `awsSecretAccessKey` | `awsProfile` |
| Go | `APIKey` | `AWSAccessKey` | `AWSSecretAccessKey` | `AWSProfile` |
| Java | `.apiKey()` | `.awsAccessKey()` | `.awsSecretAccessKey()` | `.awsProfile()` |
| C# | `AwsClientOptions.ApiKey` | `AwsClientOptions.AwsAccessKey` | `AwsClientOptions.AwsSecretAccessKey` | `AwsClientOptions.AwsProfile` |
| Rust | `Auth::ApiKey` | `Auth::provider()` | `aws_credential_types::Credentials` | `Auth::Profile` |

Ruby names the secret key `aws_secret_access_key`.

**What about the region option?** Python's `aws_region` becomes `awsRegion` in TypeScript and PHP, `AWSRegion` in Go, `.region()` in Java and Rust, and `AwsClientOptions.AwsRegion` in C#.

**Does region lookup behave the same everywhere?** It does not. Without the option, the client reads `AWS_REGION`, and every SDK but Java tries `AWS_DEFAULT_REGION` next. TypeScript and Rust continue to the AWS config file. Java touches the environment only through `AwsBackend.fromEnv()`, whose default AWS Region provider chain also covers the AWS config file and EC2 instance metadata.